A release-notes bot on Claude Managed Agents usually runs straight through, but now and then it stops in the middle of a job and appears to hang. The last activity in its log is a tool call with no result after it.

The call may be waiting for approval. An `agent.tool_use` or `agent.mcp_tool_use` event in the session's stream with `evaluated_permission == "ask"` means that the call is paused for the client's decision. Two permission policies produce this state: `always_ask`, and `auto` when no determination was made for the call. An agent set to `auto` can therefore still pause. In the Anthropic Python SDK, the stream loop detects the pause like this:

```python
for event in stream:
    if (event.type == "agent.tool_use" or event.type == "agent.mcp_tool_use") and event.evaluated_permission == "ask":
        print(f"Waiting for a decision on {event.id}")
```

The client answers with a `user.tool_confirmation` event.